While writing type definitions for his team's client code, Kwame, a developer who maintains an internal wrapper around the Claude API, hits a modeling question. The API can create links for a customer to open, and he needs to know how it describes what that customer does after opening one, and how his code should tell one kind apart from another.

In the Claude API's beta user profiles, the Action URLs reference answers this with `BetaUserProfileAction`. It is the action that the person who opens the action URL takes. It is discriminated by `type`, meaning the value of the `type` field identifies which kind of action an object is. The definition reads:

```
BetaUserProfileAction = BetaUserProfileEnrollEndUserAction
```

Kwame therefore keys his model on the `type` field. The definition lists one variant, `BetaUserProfileEnrollEndUserAction`, whose `type` is `"enroll_end_user"`, so that is the one case his wrapper has to represent.